**How to move a workspace off customer-owned storage**

Enterprise Frontier Safeguards (EFS) is Anthropic's beta Zero Data Retention offering for eligible organizations. It writes Sealed Safety Data (encrypted prompts, responses and model reasoning) to a bucket in your cloud account. Retiring that bucket has consequences for the workspace and for Anthropic's access to the bucket.

1. **Confirm that you intend to leave EFS.** Customer-owned storage is a requirement of EFS. A workspace that stops using it is no longer on EFS.

2. **Consider who can review findings afterward.** Under EFS, Anthropic Human Review is always off, and automated safety monitoring checks traffic without a person seeing the content at that step. If the workspace ends up on Anthropic-managed storage with Anthropic Human Review on, a small and specialized Anthropic team is able to review the findings of that monitoring.

3. **Leave the bucket's contents as they are.** The one change you may make is to write your team's response files, and that applies only if the bucket receives Safety Cases, the cases that people at your organization review. Do not write other objects or tidy up existing ones.

4. **Delete the storage destination.** After you stop using the bucket, delete its storage destination if you can.

5. **If the deletion isn't possible, contact Anthropic first.** Talk to your Anthropic account team before you remove Anthropic's access to the bucket. The passing of time does not lift this requirement. It holds even once everything in the bucket is past the retention period.